**Announcing upload support from a TypeScript connector**

To state that its tools can take a user's file from Claude, a connector's remote MCP server advertises the experimental File Uploads and Downloads extension when the server object is created. In TypeScript with `@modelcontextprotocol/server` 2.4.0, an empty `upload` object is placed under the extension's ID, inside the `extensions` member of the `capabilities` passed to the low-level `Server`.

```ts
const FILES = "io.modelcontextprotocol/files";

const server = new Server(
  { name: "example", version: "1.0.0" },
  { capabilities: { tools: {}, extensions: { [FILES]: { upload: {} } } } }
);
```